# Recipe: Turning a List of Prompts into One Message Batch (Claude API, Rust)

You have several independent prompts and want to send them to `claude-opus-5-6` as a single job through the Message Batches API. This recipe uses the Anthropic Rust SDK and assumes that `client` already exists and `MessageParam` is in scope.

**1. Import the two request types.** Both come from the batches module, `anthropic::types::messages::batches`.

```rust
use anthropic::types::messages::batches::{BatchCreateRequest, BatchCreateRequestParams};
```

The same module supplies `MessageBatchProcessingStatus` and `MessageBatchResult` for the later stages, while `StopReason` is imported from `anthropic::types::messages`.

**2. Map each prompt to an entry.** Every entry needs two builders. The inner one produces a `BatchCreateRequestParams`, which is the type a batched request requires in place of `MessageCreateParams`. The outer one wraps those parameters with a `custom_id`, a name you pick for that request.

```rust
let requests = [
    ("tides", "Explain why tides happen"),
    ("seasons", "Explain why seasons change"),
    ("eclipses", "Explain what causes an eclipse"),
]
.map(|(id, prompt)| {
    let params = BatchCreateRequestParams::builder()
        .model("claude-opus-5-6")
        .messages([MessageParam::user(prompt)])
        .max_tokens(16000)
        .build();
    BatchCreateRequest::builder().custom_id(id).params(params).build()
});
```

**3. Submit the collection.** The mapped array of `BatchCreateRequest` values goes directly to `create`.

```rust
let batches = client.messages().batches();
let batch = batches.create(requests).await?;
println!("Created {}", batch.id);
```

**4. Save the ID.** The call returns a batch object rather than the three explanations. Processing can run for as long as 24 hours, so write `batch.id` somewhere you can read it later, when you check the status and fetch the results.